Customers keep telling Jonas that the search page is slow. He is the developer responsible for it, and his logs show a fast average response time. He can't tell which signal to trust.

Feedback shows what users say, while usage data shows what they do, and connecting the two produces the most powerful insights. A Claude Project is the place to bring them together. Jonas uploads his feedback analysis to a Claude Project along with the usage analytics, then asks Claude about the mismatch:

```
Users complain about search being slow, but our logs show it
averages a fast response time. What's actually happening?
```

Because both the qualitative comments and the quantitative data are in the Project, Claude can investigate the discrepancy using the two together.